Authenticating with AWS, configuring a region, verifying credentials and pinning models became guided steps for Bedrock users of Claude Code on April 4, 2026. The entry point is the "3rd-party platform" choice on the login screen. The feature behind that choice, which shipped in Claude Code 2.1.92, is the interactive Bedrock setup wizard.